**Avoiding refused requests on EFS launch day**

*So here's my worry: our shared workspace handles customer requests and a few unrelated jobs too. What could break when we enable EFS on it?*

Requests that lack an approved user profile ID are at risk. After Enterprise Frontier Safeguards (EFS) is on for a Claude Platform workspace, Anthropic can refuse them. For an existing workspace that carries traffic, do three things before turning EFS on: get the user profiles of that workspace's customers approved, send those profile IDs, and move any other traffic out of the workspace. Your unrelated jobs fall in that last category, so relocate them ahead of the change.